**`Exit code N` in `PostToolUseFailure` errors**

In Claude Code, `Exit code N` is the first line of the `PostToolUseFailure` hook's `error` string when a Bash or PowerShell command ran and exited. Any output the command produced follows as one block, with stdout and stderr interleaved, as in `Exit code 1\nError: Cannot find module 'express'`. The line is not always present: if Claude Code could not start the shell process itself, the payload may hold a bare failure message.